**Q: I figured the error text in my Python tool was only for my own debugging, so I just raise "failed". Does Claude even see it?**

Claude does see it. When Claude encounters an error from a tool function (a Python function it calls to get extra information), it sees the exact error message. The Claude Academy course on Claude with Google Cloud's Vertex AI therefore recommends meaningful messages: Claude might call the function again with corrected parameters. After an error like "Location cannot be empty", for example, Claude might retry the call with a proper location value. A bare "failed" doesn't say which parameter was wrong or why. The retry is a possibility and not a guarantee, but a specific message gives Claude what it needs to adjust its approach.